**`-32603` (Internal error) under SEP-2663**

`-32603`, labeled Internal error, is the standard JSON-RPC code that servers MUST return for internal errors under SEP-2663, the Model Context Protocol's Tasks Extension proposal (created 2026-04-27). The extension lets servers respond to `tools/call` with an asynchronous task handle, and this code is one of its protocol error cases. Servers SHOULD also supply informative error messages that describe what caused an error. SEP-2663 has Final status and is a historical record, so the current MCP specification holds the authoritative requirements.